A solo developer with a recipe app hears that Claude Opus 4.5 is retiring. His workaround is to trim the date from the model name, turning `claude-opus-4-5-20251101` into `claude-opus-4-5`, in the hope that the shorter name will keep working.

It won't. `claude-opus-4-5` is the same model's ID without a date, and it is included in the retirement, which falls on January 22, 2027 on the Claude API. Claude Sonnet 4.5 followed the same rule: `claude-sonnet-4-5` was retired together with `claude-sonnet-4-5-20250929` on November 30, 2026 on Anthropic-operated platforms.

The fix is to name a different model. For Claude Opus 4.5, the recommended replacement is `claude-opus-5-6` or `claude-opus-5-5`. For Claude Sonnet 4.5, it is `claude-sonnet-5-6`. When he searches his code for leftovers, he should look for both the dated and the undated IDs.